A market research firm runs long agent jobs and wants a small command-line utility that prints what has happened in a job so far. Holding a live connection open is unnecessary for that, and the developer has begun sketching a loop to fetch the history page by page.

Claude Managed Agents records a session's activity as events, and the Go SDK can poll them without hand-written paging. `client.Beta.Sessions.Events.ListAutoPaging`, in the beta namespace, returns an auto-paginating iterator:

```go
iter := client.Beta.Sessions.Events.ListAutoPaging(ctx, session.ID, anthropic.BetaSessionEventListParams{})
for iter.Next() {
    event := iter.Current()
    fmt.Printf("%s: %s\n", event.Type, event.ID)
}
if err := iter.Err(); err != nil {
    panic(err)
}
```

`iter.Next()` advances the loop, and `iter.Current()` returns the event at that position, with fields such as `Type` and `ID`. The call hands back only the iterator, so errors are read from `iter.Err()` once the loop has finished.